Partway through a long localization project, a translation-management assistant on Claude Fable 5.1 gains a new target language, and its `submit_translation` tool needs a revised schema. Overwriting the definition in `tools` would break preserved thinking, because the Claude API verifies each replayed `thinking` block against the unchanged conversation before it and reports such an edit as `tool_schema_changed`.

The options depend on a beta. With `inline-tools-2026-09-15`, the app keeps the name: it leaves the original definition as sent and appends a `tool_addition` carrying the new definition. Without that beta, no append-only form expresses a same-name change, so the revised text must be offered under a new name, such as `submit_translation_v2`. That new tool follows the rule for any late tool: it is appended with `defer_loading: true` and announced by a `tool_addition` in an appended `role: "system"` message.